Nothing medical goes through the office desk-reservation bot that a facilities developer maintains at a large benefits administrator. It handles floor numbers and dates, using Claude on Amazon Bedrock. While preparing to request Anthropic's enterprise safeguards for it, the developer learns from the legal team that the company signed a health-data agreement directly with Anthropic last year.

That agreement is a Business Associate Agreement (BAA), and it settles the request. When a company has a BAA with Anthropic, Enterprise Frontier Safeguards (EFS) is not currently available for that organization on Amazon Bedrock, where EFS is in beta. The limit is attached to the organization, so the harmless content of desk bookings makes no difference.

The developer should drop EFS on Bedrock from the bot's plan for now. A separate rule bars protected health information (PHI) from EFS traffic, even under a BAA with the cloud provider.